`published_version_id`, returned by the Claude Compliance API's `GET /v1/compliance/apps/code/artifacts`, identifies the version of an Artifact that a non-owner viewer would render. If the owner has pinned a version for non-owner readers, it is that version; otherwise it is the owner's latest. When `read_mode`, the field for who can view the Artifact, is `owner`, no non-owner renders any version, yet the field still reports which version would be served were `read_mode` widened. It is null for a Claude Doc or a Claude Sheet.